A marketing analyst asked Claude in a Slack channel to publish a report page, and her manager asks where it lives and how long it stays there. Artifacts published by Claude Tag, Claude working in Slack channels, are pages hosted on claude.ai. Anything that reaches one is held by Anthropic until the channel's scope is removed or the organization's retention rules for shared artifacts delete it. Removing the scope means choosing `Remove this scope` in the ⋯ menu on the channel's page, if the menu lists it; that also deletes the channel's transcripts, memory, and routines. Disconnecting the whole workspace deletes its published artifacts too. Neither control touches pages, tickets, or pull requests that Claude Tag created in connected tools, which the team cleans up there.